**Q: Am I right that Sentry just went with Claude for Seer without looking at other models?**

That's mistaken. Sentry selected Claude for Seer, its AI debugging agent, after evaluating multiple AI models, and security weighed heavily in the decision. Running Claude through Vertex AI let Sentry minimize the data it shared outside Google Cloud. Indragie Karunaratne, Sentry's Senior Director of Engineering, AI/ML, described two benefits: “We were able to preserve data residency for our customers and avoid having to add a new subprocessor by using Claude through Vertex AI.” This model choice came before Sentry extended Seer to automated fixing with Claude Managed Agents.